Contaminated output and a false picture of what the solver can do are the two harms that follow when a looked-up answer leaks into an olympiad solution. Blocking web tools for the deep-mode agent alone would not prevent this, so the coordinating agent is restricted as well: no searching the web for the problem as a favor to the deep agent, and no fetching an AoPS thread to confirm an answer. Anthropic's math-olympiad skill labels this rule orchestrator self-restraint.